A bike-share operator's Go service asks Claude where to move bikes overnight. The first reply is usually a short tool request, while the final plan needs more room, so the engineer wants a higher output limit on later requests.

The Claude Go SDK's tool runner, a beta helper that loops through tool calls, exposes its parameters as a public `Params` field. A change to `runner.Params` made between calls to `NextMessage(ctx)` applies to the next API request:

```go
message, err := runner.NextMessage(ctx)
if err != nil {
	log.Fatal(err)
}
if message != nil {
	runner.Params.MaxTokens = 2048
}
```

The history stays intact after this edit. Unlike the runners in other SDKs, the Go runner always appends the assistant message and tool results unconditionally, and modifying `Params` does not suppress that step. An engineer hoping to discard a response by editing `Params` would find that response still in the conversation.